**Office Hours with Boris Cherny: How Far AI Agents Have Spread in Four Companies**

Office Hours with Boris Cherny is a series on claude.com. Its host, Boris Cherny, created Claude Code at Anthropic, and he talks with technical leaders about what is changing for their engineering teams: how they build with Claude Code, how they design their organizations, and how workflows shift with AI. Four episodes show adoption at different points in a company's work.

Review is the focus at Uber. The episode with CTO Praveen Neppalli Naga reports that Uber ships 65,000 diffs (code changes) a week and that an AI reviewer sees 90% of them. By Naga's account, Uber began with a few small experiments, had its best engineers coach others, and matched each task to the right Claude model.

Stripe illustrates authorship. According to the episode with CEO Patrick Collison, about 36% of Stripe's pull requests, the proposed changes submitted for merging, start as a prompt. Claude Code then does the work in an isolated dev box.

Ramp covers the whole engineering lifecycle. Its episode, featuring CTO Rahul Sengottuvelu and Staff Software Engineer Austin Ray, says that agents write code, review it, monitor production and root-cause incidents. That conversation also took in Claude Code setups, loops versus dynamic workflows, and building with future models in mind.

DoorDash extends the tools company-wide. The episode with co-founder and CTO Andy Fang says DoorDash runs Claude Code across its entire company and gave every one of its 4,000 employees access to Cowork. Fang discussed delivering customer value faster by raising AI fluency across the company, and said that he was not shipping production code again until he used Claude Code.